`helm upgrade` applies the `runc` (standard container runtime) setting to the sandbox chart of self-hosted Claude Managed Agents on Kubernetes. Run it from the top directory of the archive for your server's release:

```bash
helm upgrade cma kubernetes/chart --namespace cma -f cma-values.yaml --wait
```

A first install differs in two ways. The `runc` setup happens once the sandbox values file `cma-values.yaml` is saved and before the last `helm install`, and the word `upgrade` in the command becomes `install`.